**Q: New here! I saw that Claude can now link up with apps like Resy and Booking.com, but I'm not sure what I'd actually do with that. Did Anthropic give any idea of what to ask it?**

Yes, Anthropic offered a suggestion in the Claude changelog entry announcing fifteen everyday app connectors, which are links between Claude and outside services. The entry says: "Ask Claude to help plan a trip or a dinner with the apps you already use." The two suggested uses are therefore trip planning and dinner planning, done with services you already rely on. The fifteen connectable apps include Booking.com, Tripadvisor, Viator, Resy, Instacart and Uber Eats, so you could connect the ones you use and then ask Claude for help planning.